When the ID of a plugin marketplace is already known and only that one marketplace is wanted, the Claude API can fetch it directly instead of listing all of them. The caller appends the ID to the base path `/v1/organizations/plugin_marketplaces` and sends a GET request:

```
GET /v1/organizations/plugin_marketplaces/{marketplace_id}
```

This lookup by ID belongs to the beta organization endpoints and is called Get Plugin Marketplace.